Points awarded for how a resume looks are points withheld from the question of whether the person can do the work, and in a trade the best field hire often turns in the weakest resume of the pile. From these two observations, the fair-screening reference of Anthropic's hiring-screener skill (small-business plugin) concludes that scoring on the job post's stated requirements alone produces a better shortlist. The claim sits beside a legal reason for the same rule.